Over a year, freelance developer Keiko installed Claude Code with npm, later with Homebrew, and most recently with the install script. Now the version number she sees isn't the one she expects, and she wonders which copy is running.

Having several Claude Code installations on one machine can cause version mismatches or unexpected behavior. If she finds more than one, she should keep a single installation and remove the extras. The recommended one to keep is the native install, which lives at `~/.local/bin/claude` on macOS and Linux, or at `%USERPROFILE%\.local\bin\claude.exe` on Windows.

On her Mac, Keiko lists what is on her PATH with `which -a claude` (Windows PowerShell users run `where.exe claude`), keeps the native copy, and uninstalls the npm and Homebrew ones.